An opening prompt to an AI model seldom nails the result, and a teacher should expect to revise it. Every response teaches something, and the teacher uses that lesson to refine the following prompt. This repeated refinement is why Claude Academy's "AI Fluency for K-12 Educators" course describes its Description-Discernment loop, the cycle of describing a request and judging the reply, as iterative.